A procurement specialist is reviewing a cloud cost vendor and has one worry. Vendors pick an AI model when they build a product, and he wants to know whether this one stayed on its original choice or moved on as newer models appeared.

In Pelanor's case, Anthropic's case study says it moved on. Pelanor, whose FinOps platform uses Claude to explain cloud spending in conversation, first selected Claude after evaluating multiple AI models, with Claude 3 Opus showing superior performance in that comparison. After that choice, Pelanor continued to adopt Anthropic's most advanced model releases, including Claude 4 Opus. The stated reason was to stay ahead as the platform scaled. So the specialist can note two named versions in Pelanor's history: Claude 3 Opus at selection and Claude 4 Opus among the later adoptions.